**Removing `tunnel-domain` from the `mcp-tunnel` Secret on Helm**

This patch removes the stored domain from a Helm install of a Claude Enterprise MCP tunnel whose server certificate is issued by the setup component:

```bash
kubectl -n mcp-tunnel patch secret mcp-tunnel -p '{"data":{"tunnel-domain":null}}'
```

Once it has run, new pods can't start until setup passes. Prepare the setup command before patching and run it immediately afterward. An install with a different name uses that name in place of `mcp-tunnel`, and a research preview tunnel must be on release 3.0.0 or later.